When a user wants to look at an Agility CMS site's page tree or sitemap, read one of its pages, create a new page or folder, or place components (modules) on a page, the request concerns the site's page structure. The Agility CMS plugin in the Claude marketplace handles both exploring and changing that structure through its build-pages skill.